Tutors on Elena's platform keep one browser tab open all day and move from call to call. Her code subscribes to call events every time a lesson begins and never unsubscribes, and she worries about what piles up in memory.

The event-handling guide for the Zoom Video SDK for Web, in the partner-built Zoom plugin of Anthropic's knowledge-work-plugins repository, says to remove event listeners with the client's `off()` method to prevent memory leaks. The call takes the event name and the handler function: `client.off('event-name', handlerFunction)`. To have those functions available later, the guide's `ZoomEventHandler` class stores each one in a `Map` named `handlers` as it registers it. Its `destroy()` method removes them all, and the example calls it when the `connection-change` event reports the state `'Closed'`.

```javascript
on(event, handler) {
  this.client.on(event, handler);
  this.handlers.set(event, handler);
}

destroy() {
  this.handlers.forEach((handler, event) => {
    this.client.off(event, handler);
  });
  this.handlers.clear();
}
```